**The `workspace_id` request option in the Anthropic Java SDK**

`workspace_id` is a request option for multi-workspace credentials, meaning credentials tied to more than one workspace. The Anthropic Java SDK added it in version 2.61.0 (2026-09-04). Related support on the response side had come earlier: version 2.55.0 (2026-08-18) added client helpers for accessing the workspace ID in response headers.